**Agent Skills: the basic idea**

Agent Skills are Anthropic's way of building specialized agents out of files and folders. When introducing them, Anthropic described the aim as turning expertise, procedures and best practices into reusable capabilities. The knowledge can belong to one person or to a whole organization, and once it is captured in a skill, Anthropic says that Claude can apply it automatically, every time.

A skill carries details about how its user wants work to be done. Anthropic names three kinds of work: creating documents, analyzing data and automating workflows. Because Claude receives those details from the skill, the company says, the outputs are consistent every time.

Two further properties describe how skills behave once they exist.

The first is portability. One skill runs across Claude.ai, Claude Code and the API, and it does not need to be modified for each platform. A skill that describes how to create a certain document is the same skill on all three.

The second is combination. Skills can be combined for workflows that have several steps. In Anthropic's words, "Claude uses what's needed, when it's needed—no manual selection required." A person running a multi-step workflow therefore does not pick by hand which skill applies at each stage.

**Review**

- Agent Skills are built from files and folders.
- They tell Claude how a user wants documents created, data analyzed and workflows automated.
- The three platforms on which the same skill runs unmodified are Claude.ai, Claude Code and the API.